**Every change in my Claude API latency test now has a verdict. Which groupings do I actually run together?**

A measured latency search runs three kinds of combination, where a combination is a set of changes switched on at once:

1. Every change off.
2. Every kept change that isn't a trade on. A trade is a kept change that costs quality or money.
3. That same set plus one extra at a time: each trade in turn, and each "can't tell" change still in play (one whose result fell within the noise but whose point estimate is favorable).

Run each combination on every configuration carried forward from the model, effort and thinking sweep, and put all the results in one table. Changes sized from logs aren't crossed in, and changes that can't run together go in alternative combinations.